How to reach a Model Context Protocol (MCP) server and which of its tools Claude may use are answered in separate places of a Messages API request. URL and authentication go into a server definition in the `mcp_servers` array. Tool selection and tool settings go into an entry of the `tools` array, such as this one, which is called the MCP toolset:

```json
{"type": "mcp_toolset", "mcp_server_name": "example-mcp"}
```

Together, the server definition and the toolset are the two components of Claude Platform's beta MCP connector.